"Prompts are suggestions" is how Jack Hayford, engineering lead for Outtake's agent platform, described prompting for long-running agents that get complicated over time. When an agent does not do what its builder wanted, he said, the natural response is to slip a line like "when X happens, make sure you do Y" into the system prompt. That may work initially, but in Hayford's view every single word in the prompt will probably be ignored eventually as the agent runs longer. His remarks drew on building Outtake's Recon Agent, an autonomous cyber investigator running on Claude.